Eliminating a turn saves more than reading a token from cache, in Anthropic's assessment. Not every job offers that saving: short, simple, mechanical work needs an unchanged number of turns, whereas lengthy and difficult work leaves more chances to skip a wrong approach and the tokens it would consume. Anthropic made this point about Claude Opus 5.5 in its article on context-heavy coding sessions.